`claude-opus-5-6` has no date suffix, and it is a fixed model ID for Claude Opus 5.6. No second name exists beside it: there is neither a dated variant nor a separate alias. A developer who calls Claude Opus 5.6 on the Claude API therefore has no choice to make between a dated form and a short form, and sends `claude-opus-5-6` exactly as written.